Before deep debugging of a Zoom Meeting SDK app on macOS, a short preflight check is the recommended first step in the partner-built Zoom plugin for Claude. That checklist is optional: the plugin's `meeting-sdk/macos` skill is entered through `SKILL.md`, and the checklist sits beside it as a recommended convention that the skill does not require. Its file is RUNBOOK.md, published in Anthropic's anthropics/knowledge-work-plugins repository on GitHub under the title "Meeting SDK macOS 5-Minute Preflight Runbook".